**Inherited a service that talks to Claude over bedrock-runtime. Product wants it to read photos, and maybe run as a Managed Agent later. Feasible?**

Reading photos is feasible today. Amazon Bedrock (bedrock-runtime) offers Claude vision through the Messages API for all models. Send every photo as base64-encoded data, keep each one at or below 5 MB in its encoded form, and stay within the platform's lower total request size. Image URLs and Files API `file_id` references don't work there.

The second idea needs a different platform. The Messages API is the only route to vision listed for bedrock-runtime, with no entry for Claude Managed Agents. On AWS, Managed Agents vision is listed for Claude Platform on AWS and for Amazon Bedrock, the latter with base64 sources only.